**Where the Claude button goes when a connector offers signing in with Claude**

Developers whose remote MCP connector has a published, Verified listing in the Claude directory can add Claude as a sign-in option. People who add the connector can then create an account with the product, or link an existing one, using their Claude account. The option is in beta: endpoints, parameters and behavior can change, and it might not be suitable for production use.

The work happens on the connector's authorization server, the system that hosts its authorization endpoint, login page and permission screen. That server has two places where a Claude button can appear, and only one of them is mandatory.

**The login page (required).** The Claude button sits next to the other ways of logging in that the product offers. The requirement follows from how these accounts are created. Someone who signed up with Claude never set a password with the product, so on a later visit the button is what lets that person back in.

**A page for requests with `idp_hint=claude` (optional).** A person who adds the connector on a plan and app that offers the option sees a dialog box in Claude that asks **How do you want to sign in?** It has two choices, **Continue with Claude** and **Use a different login**. When the person chooses to sign in with Claude, Claude sends the parameter `idp_hint=claude` to the authorization server. A developer may build a page with a Claude button for those requests, but is free to leave it out.

The two placements serve different moments. The login page button covers people returning to an account they made with Claude, while the optional page handles someone who has just picked Claude in the dialog box. **Use a different login** opens the product's usual login page.